An office manager likes to tidy files herself and wants her hand edits to match what Claude writes. The memory-management skill in Anthropic's productivity plugin lists its formatting conventions. Terms in `CLAUDE.md`, the short working-memory file, are set in bold so that the file is easy to scan. The glossary, `memory/glossary.md`, uses tables for easy lookup. Filenames are lowercase with hyphens, as in the skill's samples `project-phoenix.md` and `todd-martinez.md`. Nicknames and alternate names are always captured. A table in `CLAUDE.md` with bolded entries looks like this made-up sample from the skill:

```markdown
## Projects
| Name | What |
|---|---|
| **Phoenix** | DB migration, Q2 launch |
| **Horizon** | Mobile app redesign |
```